**We run Claude on the direct API, on AWS and on Google Cloud. Does the version header change per platform when we list compliance review cases?**

No. Anthropic's curl examples for List Review Cases (`GET /v1/compliance/review/cases`, in the beta compliance API) send an identical version header on all three: the Claude API, Claude Platform on AWS, and Google Cloud (Anthropic managed).

```bash
-H 'anthropic-version: 2026-10-21'
```

The API reference marks `anthropic-version` as an optional header, yet each of the three examples includes it with the value `2026-10-21`. The parts that do vary by platform are the URL and the authentication: a bearer API key on the Claude API, SigV4 signing on AWS, and a Google access token on Google Cloud.